**Q: Ankra plugin for Claude: which skill sets up AI review on pull requests?**

A: That is `ankra-ai-gateway`. This skill in the Ankra plugin configures Ankra's AI Gateway across Slack, Microsoft Teams, GitHub, GitLab and Bitbucket. It covers the AI code review that runs on every pull request, including per-repository rules for that review. The same skill also handles the Ask/Agent safety modes, which are set per connection. The two settings therefore have different scopes: safety modes belong to a connection, and review rules belong to a repository.